**The `interrupt()` sequence on `ClaudeSDKClient` (Python Agent SDK)**

`await client.interrupt()` stops a task that was started with `client.query(...)` on the Python Agent SDK's `ClaudeSDKClient`. After the call, a `receive_response()` loop has to drain the interrupted task's messages, its `ResultMessage` included. Only then does the program send the next query, whose answer is read by a second loop.

```python
import asyncio
from claude_agent_sdk import ClaudeSDKClient, ClaudeAgentOptions


async def main():
    options = ClaudeAgentOptions(allowed_tools=["Bash"], permission_mode="acceptEdits")
    async with ClaudeSDKClient(options=options) as client:
        await client.query("Count from 1 to 100 slowly, using the bash sleep command")
        await asyncio.sleep(2)
        await client.interrupt()
        async for message in client.receive_response():
            print(message)  # drain

        await client.query("Just say hello instead")
        async for message in client.receive_response():
            print(message)


asyncio.run(main())
```